Write, list and permanent delete, with no read: that is the set of abilities Anthropic has over transcripts through the role built for them in a Claude Platform Enterprise Frontier Safeguards (EFS) bucket that the customer holds in Amazon S3. Switching to the role that handles review work, `anthropic-efs-${RoleDigest}-review`, does not open a transcript's contents either. The objects in question sit under `transcripts/`, and the IAM role that places and removes them is `anthropic-efs-${RoleDigest}-transcripts` (the CloudFormation template fills in `${RoleDigest}`).